# Code review: translating `updated_fields` in Claude Tag events

This Python helper turns Activity Feed names into labels for Claude Tag changes. The Claude Tag API is a beta for Claude Enterprise organizations. The first draft was:

```python
def label(updated_fields):
    names = {"system_prompt_addendum": "channel instructions",
             "self_sleep": "reply_mode", "wake_level": "reply_mode"}
    return [names[f] for f in updated_fields]
```

**One table isn't enough.** `system_prompt_addendum` means a Slack channel's or workspace's `instructions` in `ccr_agent_updated`, and a Bundle's instructions in `ccr_agent_proxy_profile_updated`. The Bundle event doesn't include the instruction text, so a label can only say that it changed.

**`reply_mode` prints twice.** Each change to it lists both `self_sleep` and `wake_level`, so collect labels in a set.

**`is_virtual` raises `KeyError`.** It names no setting. It signals that nobody had stored a setting or attached a Bundle there before the API request: the channel was set up with no settings, or Claude was never used in the workspace (unless connecting its Enterprise Grid set it up). A reply mode chosen in Slack and the starting model of a code channel (one started from another channel) aren't counted as stored.

```python
NAMES = {
    "ccr_agent_updated": {
        "slackbot_version": "enabled",
        "system_prompt_addendum": "instructions",
        "default_model": "model",
        "default_environment_id": "environment_id",
        "guest_policy": "guest_policy",
        "self_sleep": "reply_mode",
        "wake_level": "reply_mode",
    },
    "ccr_agent_proxy_profile_updated": {
        "system_prompt_addendum": "Bundle instructions",
        "github_installation_permissions": "Bundle repositories",
        "plugin_ids": "Bundle plugins",
    },
    "ccr_agent_proxy_credential_updated": {
        "display_name": "display_name",
        "host_constraint": "allowed_hosts",
        "auth": "auth",
    },
}

def label(event_name, updated_fields):
    table = NAMES[event_name]
    return {table.get(f, f) for f in updated_fields if f != "is_virtual"}
```

**One gap remains.** The credential table has no entry for `path_prefixes`. Changing only that field records `ccr_agent_proxy_rule_updated` and no credential event.